A travel-planning app lets an agent research itineraries, and its developer wants no single run to overspend. His workaround is a background worker that checks cost repeatedly and stops the session once the number passes a threshold.

Claude Managed Agents (beta) has a built-in replacement: a session budget. This is a hard dollar cap enforced at public list rates, and it is the recommended way to limit spend instead of polling usage and halting the session by hand. The platform prices the session's consumption continuously. When list cost reaches the cap, each thread is paused before it makes its next model request.

With a budget set on the session, the worker can be removed. The app can still notice the pause, because a `session.usage` event is emitted when a thread pauses at the budget. Budget amounts are in cents, so "500" means $5.